**What do I give up by setting `list_models` to false on a Bedrock-backed self-hosted Claude Managed Agents server?**

You turn off the server's reading of Amazon Bedrock's model lists. The server reads those lists so that agents can use a model released after the server's own release. When a model is newer than your server's release, you might need to add it to the server's settings yourself.

In exchange, two permissions become unnecessary. Reading the lists is what calls for `bedrock:ListFoundationModels` and `bedrock:ListInferenceProfiles` on resource `*`.

```yaml
inference:
  provider: bedrock
  region: us-east-1
  list_models: false
```

The invoke permissions are unaffected. The signing identity still needs `bedrock:InvokeModel` and `bedrock:InvokeModelWithResponseStream` on the models and inference profiles in use.